Picture a bash loop on a Compute Engine instance that keeps sending Claude API requests with `curl` long after it started. No Anthropic SDK is present to renew its Workload Identity Federation credentials, so the script carries that duty: it needs a timer that triggers a refresh and a repeat of the exchange at `POST /v1/oauth/token`. The duty applies whenever the run time exceeds the number of seconds reported in the access token's `expires_in`.